Getting outputs in a house format rather than a generic template depends on format extraction, and that extraction works from what the user supplies at setup: an issues memo, minutes, consents, an org chart. If these are passed over silently, the generic template applies to all future output. The warning appears in the `cold-start-interview` skill of corporate-legal, a plugin in Anthropic's claude-for-legal repository, which calls these uploads seed documents.